Three situations put an already exchanged JWT in front of Anthropic a second time: a process restarts and offers its old token, an SDK refresh finds the token file unrotated, or a retry loop repeats a cached token. The retry loop is the usual culprit. If the JWT carries a `jti` claim, the Workload Identity Federation exchange for a Claude API token fails by default. Open `platform.claude.com/keys/workload-identity?tab=history`, the authentication history page in the Claude Console, and the reason shown is `jti_reused`.